**The `"env"` field in Claude Code's `settings.json`**

`"env"` is a field in Claude Code's `settings.json` configuration file that sets environment variables. Claude Code offers dozens of settings and environment variables, and placing the variables in `"env"` removes the need for wrapper scripts, meaning small scripts written only to set variables before launching the tool. The Claude Code team recommends this field for that purpose.